Priya leads platform engineering at a telehealth startup. Her developers want to run Claude Code sessions in the cloud, and she needs to see whether the organization's HIPAA setup was ever widened to reach beyond its original scope.

What she is looking for is the unified HIPAA configuration. It extends the HIPAA configuration to unified Claude, Claude Code cloud sessions and other cloud features. When it is enabled for an organization, the Compliance API activity feed logs the activity type `org_hipaa_full_configuration_enabled`.

```
GET /v1/compliance/activities?activity_types[]=org_hipaa_full_configuration_enabled
```

Priya should take care not to confuse this with `org_hipaa_claude_code_cowork_restrictions_enabled`, a separate activity about Claude Code (local mode) and Cowork (local mode). A page of the feed can hold fewer than `limit` activities while `has_more` is `true`, so she should keep paging until `has_more` is `false`.